**Which env var lets self-hosted Claude Managed Agents connect to a Git host that resolves to a private address? I can't find one.**

There isn't one. The setting is `git.private_hostnames`, and it's file only, so it goes in the server's YAML settings file: `compose.config.yaml` for Docker Compose, or the `server.config` value of the server Helm chart for Kubernetes. The hostname has to appear in two places. List it in `git.allowed_hostnames` to allow the host, then list it again in `git.private_hostnames`, written without a port. For any Git hostname that's missing from `git.private_hostnames`, the server connects only to its public addresses.